Establishing success criteria is the step in building Claude-based support ticket routing where you and your support team agree on what good performance means, expressed as measurable benchmarks, thresholds, and goals. Seven standard criteria apply when a large language model (LLM) does the routing: classification consistency, adaptation speed, multilingual handling, edge case handling, bias mitigation, prompt efficiency, and explainability score. A separate group of criteria, including routing accuracy and time-to-assignment, can be useful whether or not an LLM is involved.